**Linux admin here. Our bubblewrap binary isn't on `PATH`, and some developers run Claude Code in unprivileged containers. What do I set for the sandbox?**

Claude Code's sandbox, which isolates Bash commands from the filesystem and network, has a key for each situation.

For the binary's location, use `sandbox.bwrapPath`. It points the sandbox at a bubblewrap binary outside `PATH`. This key is managed-only, so it has to come from the settings your organization deploys, and developers can't supply it from user, project or local files.

For the containers, use `sandbox.enableWeakerNestedSandbox`, which runs the Linux sandbox inside an unprivileged container. That one is allowed in any settings file: `~/.claude/settings.json`, `.claude/settings.json`, `.claude/settings.local.json`, or managed settings.